An operations lead created his own self-hosted environment, tagged his agent with a profile name in its metadata, and started a session. The dispatcher log answers with `no profile for environment env_...; refusing`.

In the `openshell-policy/` demo of Anthropic's `claude-quickstarts` repository, a profile is a named set of policy settings, and a session's profile comes only from the operator's map of environments to profiles. Metadata on the session or the agent never chooses a profile, by design, so his tag had no effect. The dispatcher refuses any environment missing from the map. Since he made the environment himself rather than through `make apply`, he adds `ANTHROPIC_ENVIRONMENT_ID=env_...` to `openshell-policy/.env` and maps it, here to the demo's `hello` profile:

```
.venv/bin/agentpolicy environment set env_... hello
```

The general form is `agentpolicy environment set env_... <profile>`.